**Turning on pay-as-you-go before exam season**

Ms. Okafor teaches chemistry and subscribes to Claude Pro. Last term she hit her limit halfway through writing practice papers and had to finish them by hand. This term she wants to prepare ahead of time.

Usage credits let individuals on Pro, Max, and Ultra plans continue at standard API rates after reaching their plan's limits. To enable them, she does the following:

1. She navigates to **Settings > Usage** in her Claude account (claude.ai/settings/usage).
2. She locates the **Usage credits** section and clicks the toggle.
3. She sets up a payment method if one isn't already configured.
4. She configures her spending preferences.

Enabling the toggle is not the last step. She also needs to purchase credits with "Buy usage credits" to cover usage beyond her plan's limits.